A Messages API request that uses code execution shows where Anthropic's beta Zero Data Retention offering stops. In a workspace configured for the offering, the request is covered no matter which Claude model handles it, yet the code execution container is not, because the feature stores that data for its own use. The same goes for uploads to the Files API, results from the Batch API and sessions in Claude Managed Agents. This boundary belongs to Enterprise Frontier Safeguards (EFS).